Code that parses file-operation output from the Claude API's code execution tool should branch on the result type, because the fields change with the command. Diff lines marked `-` and `+`, along with old and new line positions, signal an edit:

```json
{
  "type": "text_editor_code_execution_str_replace_result",
  "old_start": 3,
  "old_lines": 1,
  "new_start": 3,
  "new_lines": 1,
  "lines": ["-  \"debug\": true", "+  \"debug\": false"]
}
```

The fields `file_type`, `content`, `num_lines`, `start_line`, and `total_lines` belong to `text_editor_code_execution_view_result`. A lone `is_file_update` flag marks `text_editor_code_execution_create_result`. These shapes all come from the `text_editor_code_execution` sub-tool.